Dana teaches evening Spanish classes and wrote a Telegram bot that sends her students a word of the day. The bot stops whenever she closes her laptop, so she is asking where it could live and keep running around the clock.

Her question matches the stated purpose of cmo-studio, a component of the CMO Studio plugin in the Claude marketplace. Its description begins: "Use when the user wants to put an app, website or bot online or asks where to host it". The examples that follow include running a Telegram bot 24/7, which is Dana's case. The description also names deploying a Flask, Django, FastAPI, Node.js or Python project, and GDPR-ready hosting. To get the component, Dana adds the plugin with the "Add to Claude" link at https://claude.com/marketplace/plugins/cmo-studio. According to the listing, the AI agent then does the work over the MCP protocol, and she approves the deletes.